**Q: Before I rely on it, I'd like to know the sequence. What steps does the LSEG plugin's `/macro-rates` command go through, and which tools does it call?**

The `/macro-rates` command in the LSEG Financial Analytics Plugin has a seven-step workflow that calls five LSEG tools:

1. Gather input from the user.
2. Pull macro indicators with `qa_macroeconomic`.
3. Get the yield curve with `interest_rate_curve`.
4. Decompose real rates with `inflation_curve`.
5. Analyze swap spreads with `ir_swap`.
6. Add historical yield context with `tscc_historical_pricing_summaries`.
7. Synthesize the dashboard.

Each of the five middle steps uses one tool. The first step collects the country and any optional inputs, and the last assembles the results for presentation.